A new hire at a flower wholesaler inherits the integration with a vendor's Claude-based supplier-email tool. His predecessor's archive holds an approval email from Anthropic, yet the status he sees today looks like a refusal. He suspects a display bug.

The two records can both be accurate. On an Enterprise Frontier Safeguards application page in the Verification Portal, Anthropic's site for applying to programs, **Not eligible yet** has two meanings: Anthropic didn't approve the application, or the approval ended. A company approved earlier can therefore see it later. What he does depends on the rest of the page. If it says when the company can apply again, he waits until then and clicks **Apply again**. If it doesn't say, he clicks **Contact support**. Enterprise Frontier Safeguards is in beta.